A logistics company rolled Claude Enterprise out to its dispatchers, and the internal tools developer now keeps a spreadsheet of who may spend how much, plus an inbox of "can I get more?" messages. She wants her admin portal to handle all of it.

The Spend Limits API covers this job. It lets an admin set a spend limit on each Claude Enterprise member and see where each member's limit is inherited from. It also lets the admin review members' requests for a higher limit and approve or deny them.

Her finance team separately wants charts of cost per user over time. That is reporting, which belongs to other APIs: per-user and time-bucketed usage and cost figures come from the Analytics APIs or the Usage and Cost Analytics API. She uses the Spend Limits API for the controls and an analytics API for the charts.